`transparency_log_leaf_index` on a Compliance API Activity Feed event is a pointer into the Access Transparency transparency log (beta), not a proof. Verify inclusion before treating the event as committed in the log. The anomaly worth escalating is a present index whose inclusion proof still cannot be fetched long after a covering checkpoint, a signed commitment to the log's entries including that position, should have been published.